An Analytics API key gives access to the Claude Enterprise Analytics API, and only the primary owner of a Claude Enterprise organization can create one or turn the API on. The owner goes to the API settings page in claude.ai (**API** under **Organization settings**, at claude.ai/admin-settings/api-access) and turns on the **Analytics API** toggle. In the **Keys** section, the owner clicks **Create key**, names the key, selects the `read:analytics` scope and clicks **Create**. The displayed secret is then copied and stored in a secrets manager.